**Weird bug: after I granted a new tool through a session override, my Managed Agents agent stopped using everything it had before. What happened?**

Your override replaced the tool list. In Claude Managed Agents (beta), a value supplied in an `agent_with_overrides` object takes the place of the agent's value in full, and nothing is merged. When `tools` contains only the new tool, that tool is the session's entire set, so the agent's other tools aren't available there. Create the session again with a `tools` array holding every tool it should have: the existing ones you still want plus the addition. The same replacement rule covers `model`, `system`, `mcp_servers` and `skills`. The agent resource wasn't changed, so sessions created without the override still get the original tools. The `agent` object in the create response shows what the session actually received.